Google Calendar, when connected to Claude, allows Claude to create calendar events from an event tracker and add them directly to the user's Google calendar. For a conference, the user can ask Claude to extract the speaker name, session title and duration from the tracker and create one event for each confirmed session on the conference dates. The result is a basic schedule for visualizing logistics.